Keys in `extraBodyParams` and the other extra request options of the Anthropic PHP SDK (`extraQueryParams`, `extraHeaders`) follow the API's spelling. Write `max_tokens`, not the SDK's named parameter `maxTokens`. A key in `extraBodyParams` that matches a documented parameter replaces that parameter whole, nested values included, with no merging. In this call the extra `max_tokens` value of 2048 takes the place of 1024:

```php
$message = $client->messages->create(
    maxTokens: 1024,
    messages: [['role' => 'user', 'content' => 'Hello, Claude']],
    model: 'claude-opus-5-6',
    requestOptions: RequestOptions::with(extraBodyParams: ['max_tokens' => 2048]),
);
```